The skill version download endpoint for Agent Skills has this form:

```
GET /v1/skills/{skill_id}/versions/{version}/content
```

It downloads a version of a Skill, identified in the path by `skill_id` and `version`. Microsoft Foundry does not support this endpoint. Agent Skills themselves, the packages of instructions and resources that extend Claude, remain available on Foundry through the Messages API for Hosted on Anthropic deployments.